End customers change their details, leave, or ask for their data to be erased, and Anthropic may restrict or ban them. On Claude Platform, each of these cases is handled through the end customer's user profile: update it, delete it, or check it. Two inputs are required for any of this work. One is the set of credentials you used when creating the profile, which belong to the organization that created it. The other is the profile's ID, saved at creation, which begins with `uprof_`.